Marta, a technical writer, wants to contribute to the Model Context Protocol (MCP) but is unsure whether a guide on "how to describe your server so clients can read about it" would have a home anywhere.

It does, in the MCP Server Card Working Group. Its in-scope work includes documentation: specification sections and guidance on authoring Server Cards and on consuming them. The group's scope also covers specification work, meaning SEPs (MCP's specification proposals) or extensions that define what an MCP Server Card is and the specific format of its document. Another item in its scope is the discovery mechanism, a specification of how a Server Card document is found, with well-known URL and resource-based discovery named as examples. Marta's guide would fall under documentation, drawing on the format and discovery work.